**How to handle MCP and upload errors in Claude API beta requests**

A Claude API beta request can name an MCP server in `mcp_servers` or in an `mcp_tool_use` block. When such a request fails, read the HTTP status and the `error_code`, then follow the step that matches.

1. **HTTP 400, `mcp_server_name_invalid`.** The model does not accept the name of an MCP server that the request names. Look for the name in both places where it can appear, `mcp_servers` and any `mcp_tool_use` block. Rename the server everywhere the request names it, then retry. The details object, `BetaMCPServerNameInvalidErrorDetails`, has this shape:

```json
{ "error_code": "mcp_server_name_invalid" }
```

2. **HTTP 403, `organization_mcp_servers_disabled`.** An admin of the organization has turned off MCP servers in the Console, so the request cannot use `mcp_servers`. The cause is that organization setting and has nothing to do with how the server is named. The details type is `BetaOrganizationMCPServersDisabledErrorDetails`.

3. **HTTP 400, `request_body_timeout`.** This code concerns the upload of the request rather than MCP. The request body did not finish arriving in time, so nothing was done. Send a smaller body, or send it over a faster connection. Its details type is `BetaRequestBodyTimeoutErrorDetails`.

The first and third codes share status 400, so the status alone does not say whether to rename a server or to change how the body is sent. The `error_code` value settles that.